A year after launch, nobody at a funeral-home software vendor has looked at the Claude Platform setup behind its obituary-drafting tool. Monthly bills vary without explanation, and people who changed teams still appear as members. The new maintainer wants a short recurring checklist.

Workspaces, the divisions of an organization that hold members, keys and limits, need three kinds of upkeep:

1. **Set limits.** Spend limits cap a workspace's monthly spending. Rate limits cap requests, input tokens or output tokens per minute. Together they prevent unexpected costs and share resources fairly. They cannot raise the organization's limits, and a spend limit on the default workspace might not count or stop some usage there.
2. **Audit access.** Review membership periodically so that only appropriate users remain.
3. **Monitor usage.** Track workspace-level consumption with the Usage and Cost Analytics API, which reports usage and costs by workspace.